# Code review: a shell script that updates a workspace role (Claude API)

A teammate submitted this call to the Claude API's Update Workspace Member endpoint, intending to make a user an admin of a workspace:

```bash
curl https://api.anthropic.com/v1/organizations/workspaces/$WORKSPACE_ID/members \
    -H 'Content-Type: application/json' \
    -d "{\"user_id\": \"$USER_ID\", \"workspace_role\": \"admin\"}"
```

**Comment 1: the user belongs in the path.** This endpoint identifies its target with two string path parameters, `workspace_id` for the Workspace and `user_id` for the User. The URL should end in `/members/$USER_ID`.

**Comment 2: trim the body.** The only body parameter is `workspace_role`, typed `WorkspaceRole`, which states the user's new role. Remove `user_id` from the JSON once it has moved to the URL.

**Comment 3: `admin` is not a listed role.** The accepted values are `"workspace_user"`, `"workspace_restricted_developer"`, `"workspace_developer"`, `"workspace_billing"` and `"workspace_admin"`. The last one is the value this script needs.

**Comment 4: the API key is missing.** Pass it as a bearer token in the `Authorization` header.

**Comment 5 (not blocking): the version header.** `anthropic-version` is an optional string for this endpoint, so its absence is not a defect. The corrected version below includes it with the value `2026-10-21`.

```bash
curl https://api.anthropic.com/v1/organizations/workspaces/$WORKSPACE_ID/members/$USER_ID \
    -H 'Content-Type: application/json' \
    -H 'anthropic-version: 2026-10-21' \
    -H "Authorization: Bearer $ANTHROPIC_API_KEY" \
    -d '{
          "workspace_role": "workspace_admin"
        }'
```

With these changes, the URL names the workspace and the user, the headers carry the key, and the body holds only the new role.